A new Google Cloud project is the way to keep zero data retention (ZDR) off certain requests on Claude Models on Google Cloud (Google managed). One example is traffic from your customers ("end customers") who aren't eligible for ZDR but use the models that your terms cover. Set the project up to meet the 30-day data retention requirement of the models it uses. Then ask your Anthropic account team to keep ZDR off it, and don't link it in the Verification Portal until they confirm.